The review of a current support process, done before Claude takes on ticket routing, should cover existing automation and hard cases. It asks whether automated rules or workflows are already in place and in what cases they fail. It also asks how edge cases or ambiguous tickets are handled. Greater knowledge of how humans deal with certain cases lets a developer work better with Claude on the task.